Before a quarterly board meeting, Mei-Ling, who heads growth at a pet food maker, is handed three questions. How does the company stack up against rivals when shoppers ask AI assistants for advice? Where do those assistants get their information? Is the picture improving or getting worse?

Each question matches something that the Claude marketplace listing for OpenLens says the plugin does. OpenLens measures how a brand appears in AI-generated answers. According to the listing, users can compare their brand against competitors, see which sources the AI engines cite, and track how the brand's presence shifts over time. The engines are ChatGPT, Perplexity, Google AI, Gemini, Grok, Claude, and DeepSeek.

Mei-Ling would connect OpenLens to Claude through "Add to Claude" on the listing. Its tools include `add_competitors` and `get_citations`.